**Which areas of Automox Claude can reach**

Vulnerability sync, webhooks, worklets, audit and reports are among the areas for which Claude gains tools when it is connected to an Automox environment. Devices, policies, patches, groups and Splashtop remote control are covered too. Those ten areas belong to a set of 18 tool domains in the official Automox MCP server, a Model Context Protocol server that the Claude marketplace lists as the Automox plugin.